**Q: Reviewing a pull request that moves us from Claude Opus 4.8 to Claude Fable 5.2. It keeps our existing effort value and covers only the Opus 4.8 items. Approve?**

Not yet, for two reasons.

The effort value was tuned for Claude Opus 4.8 and shouldn't be carried over. Ask for a fresh effort sweep, which means trying the effort levels against your own evals on Claude Fable 5.2 and choosing from the results.

The migration also includes the Claude Opus 5 checklist, worked through with `claude-opus-4-8` as the model ID being replaced. It applies because the two Opus models share traits such as accepting `thinking: {type: "disabled"}` and forced tool choice. Where the Claude Opus 5 and Claude Opus 4.8 guidance differ, follow the Claude Opus 4.8 guidance.